An error message from a background job may not say which job raised it. Anthropic's Python loop for async tools on the Claude Messages API therefore records what identifies the work, such as a package name, when the call starts. A failure then reads like "api: RuntimeError: The test run was stopped." and has `"status": "failed"`. Success is plainer: same `tool_use_id`, output in `content`, no `status` field.

```python
running: dict[str, futures.Future[str]] = {}  # by tool_use id
packages: dict[str, str] = {}                 # by tool_use id
```

Calls that the application stops are named the same way. The identifying text lives in `packages`, and `future.exception()` separates failure from success.